Workload Authorization Grant (WAG), an open standard for agent access built on OAuth, offers different starting points depending on what a developer is building. Someone building an MCP server can accept WAGs from Claude Managed Agents, or can add support for any agent platform using the protocol extension. Someone adopting WAG in an agent platform or other tool can read the specification and follow its development on GitHub.